A ticketing company's identity provider has a public address and an allowlist that blocks Anthropic, so the developer routes Claude's OAuth calls through the company's MCP tunnel in Claude Enterprise. The internal MCP servers use private addresses, but this new destination doesn't.

The tunnel's proxy has a set of allowed address ranges, by default the RFC 1918 private ranges. When a route's address falls outside them, the fix is to add the narrowest range that covers it to `upstream.allowed_ips`. The setting goes under `gateway.config` in the chart values, or in `config/mcp-proxy.yaml` on Docker Compose, with `allowed_ips` nested under `upstream`.

The list replaces the default, and all routes share it. A list holding only the identity provider's range would drop the private ranges, so the developer also includes the ranges that the existing MCP servers use.